**Q: What's the difference between global and regional for Claude on Bedrock, and does one cost more?**

Amazon Bedrock offers two endpoint types for Claude in Amazon Bedrock (the Messages API on `bedrock-mantle`), and regional is the more expensive one.

A **global** endpoint routes requests dynamically across all available regions to maximize availability, and it has no pricing premium. A **regional** endpoint resolves to the one AWS region you specify, which serves data-residency requirements, and it is priced 10 percent above global.

Choose regional when requests must resolve to a single named region. When availability is the priority and no such requirement exists, global avoids the 10 percent premium.